**`resume` and the budget it selects**

`resume` in `ClaudeAgentOptions` (Claude Agent SDK for Python) carries continuity from one run to the next. The Claude Cookbook's scheduled repository reviewer fills it from `resume_session_id`, which is `None` for a cold run and the persisted session id for a follow-up. That same variable chooses `max_budget_usd`, the spend cap. A run stops only after spend has already passed the budget, so a cycle can finish over the cap.

```python
FIRST_RUN_BUDGET_USD = 0.25
FOLLOW_UP_BUDGET_USD = 0.20

options = ClaudeAgentOptions(
    max_budget_usd=FOLLOW_UP_BUDGET_USD if resume_session_id else FIRST_RUN_BUDGET_USD,
    resume=resume_session_id,
)
```